**My highlight for Claude API citations always grabs one character too many. I'm treating `end_char_index` as the quote's last character. Isn't it?**

It isn't, and that's your off-by-one. In a `char_location` citation, the kind returned for plain-text documents, `end_char_index` points to the first character after the quote, one past the end. Both `start_char_index` and `end_char_index` count characters from the start of the document, beginning at 0.

Take a citation with `start_char_index` 47 and `end_char_index` 95. The quote starts at character 47, and its last character is number 94. A Python slice already excludes its end value, so if `returns_policy` is the string you sent as the document, this covers the quoted span:

```python
returns_policy[47:95]
```